Twinkle Hub, an open data service in the Claude marketplace, holds different material for Hong Kong, South Korea, Japan and Singapore. For Hong Kong it covers Legislative Council Hansard and bills, Monetary Authority data and spatial layers. For South Korea it covers statutes and court precedents. For Japan and Singapore it covers the national open data catalogues.